**Q: For a portfolio review in Claude for Financial Advisors, I assume performance and tax lots come from two different systems. True?**

True. The `portfolio-rebalance-review` skill runs a portfolio review for a client or household, and it takes its data from two places. Performance is pulled from the connected portfolio platform, which can be Orion Connect, Addepar or Envestnet/Tamarac. Holdings and tax lots come from the custodian. The result is information for the advisor to evaluate: in the Claude for Financial Advisors plugin, Claude gathers, compares and presents the data, while the advisor exercises judgment and makes the recommendation.